The Anthropic token exchange at `POST /v1/oauth/token` confirms a working Azure managed identity setup for Workload Identity Federation by returning status `200`. Its response contains an `access_token` that starts with `sk-ant-oat01-` and an `expires_in` value counted in seconds. Run the test on the Azure resource itself, such as the VM or Container Apps workload that has the identity, with code that fetches the Microsoft Entra token and exchanges it for Claude API access.